# Worked example: one task from request to cleanup

This example follows a single invented task through the rules of the task-management skill, which belongs to the productivity plugin in anthropics/knowledge-work-plugins and stores tasks in a file called `TASKS.md`.

**The line formats.** The skill defines one form for an open task and another for a completed one:

```markdown
- [ ] **Task title** - context, for whom, due date
- [x] ~~Task~~ (date)
```

Extra details go in sub-bullets beneath the task line.

**Adding.** A user says, "Remind me to send the slide deck to Dana by May 9; it needs the updated chart." For "add a task" or "remind me to", the skill tells Claude to put the item in the Active section in `- [ ] **Task**` format and to include any context the user gave, such as who it is for and the due date. The skill's conventions add a bold title for scannability, "for [person]" because this is a commitment to someone, and "due [date]" for the deadline:

```markdown
## Active
- [ ] **Send slide deck** - for Dana, due May 9
  - Include the updated chart
```

**Completing.** Later the user says, "Finished the slide deck." On "done with X" or "finished X", Claude is to find the task, change `[ ]` to `[x]`, strike it through, add the completion date and move it to Done:

```markdown
## Done
- [x] ~~Send slide deck~~ (May 8)
```

**Clearing.** The skill keeps items in Done for about one week, after which old items are cleared.